**Importing into Zoom Docs**

To create a Zoom Docs file by import, an integration posts to the imports path. A separate GET request, with the import's ID in its path, checks the status of that import:

```
POST https://api.zoom.us/v2/docs/imports
GET https://api.zoom.us/v2/docs/imports/{importId}/status
```

The Zoom Docs API inventory in the Zoom plugin from Anthropic's knowledge-work-plugins repository summarizes these as "Create a new file by import" and "Get file import status". Their operation IDs are `Createanewfilebyimport` and `Getdocsfileimportstatus`, respectively.